`claude_project_id`, project tags, `cost_type` and `token_type` are the four things that don't count as "another dimension" in the Usage and Cost Analytics API's project reports (beta header `analytics-usage-cost-2026-08-24`). Every other dimension, such as `model`, does count. Whether a request has one determines its longest range and how many project tags it can group by. These limits bind requests that group by project, project tag or both, and leave filter-only requests alone. Breaking one returns a `400` error.